**The `error` parameter on a Claude Platform OAuth callback**

`error` is the query parameter in which `auth.claude.com` names an authorization failure when it sends the browser back to your app's redirect URI. It arrives with three companions: `error_description`, `state`, and `iss`. The values follow OAuth 2.0 as defined in RFC 6749, apart from `user_profile_already_linked`, which isn't one of the standard's errors. Claude Platform OAuth is a Beta Service, so its endpoints, parameters, and behavior can change during the beta.